`get_setting` is an example resource in the Python guide of Anthropic's mcp-builder skill (anthropics/skills repository). It shows that a resource function in FastMCP, the official MCP Python SDK's high-level framework, can accept a `Context` parameter alongside its URI template variable. `Context` is the object FastMCP can inject for capabilities such as logging and progress reporting. The function loads the settings and returns the requested value as a JSON string:

```python
@mcp.resource("config://settings/{key}")
async def get_setting(key: str, ctx: Context) -> str:
    '''Expose configuration as resources with context.'''
    settings = await load_settings()
    return json.dumps(settings.get(key, {}))
```